The `environments`, `agents` and `vaults` modules under `anthropic::types::beta` each hold the Rust types for the Claude Managed Agents (beta) resource of the same name. Environment params live in `environments`, agent and toolset params in `agents`, and vault types in `vaults`, matching `client.beta().vaults()`. For the exact name of a binding, the `anthropic` crate's `api.md` and its source code are the references, and they should be consulted in place of a guess.

```rust
use anthropic::types::beta::agents::AgentCreateParams;
use anthropic::types::beta::environments::EnvironmentCreateParams;
```